When a patient has blood drawn, an ECG run or a drug pushed by IV during a visit, those services get codes beyond the visit code. The draw counts as a separately billable venipuncture, whatever lab it is for. An in-visit ECG or pulse-ox has a code of its own, as does every ordered lab test whose result appears in the note. Injections, infusions and IV pushes take the administration code, with an add-on per additional sequential push or hour. Anthropic's `procedure-coding` skill (anthropics/healthcare repository) groups these as ancillary services that ride alongside the visit.